**`clear_tool_inputs`: required? What does it change?**

It's optional, and it widens what one context editing strategy removes. Context editing is the Claude API beta (`context-management-2025-06-27`, called through `client.beta.messages.*`) that prunes stale content from a long-running agent's transcript. The strategy `clear_tool_uses_20250919` clears old tool results. Adding `clear_tool_inputs: true` makes it clear the parameters of the `tool_use` blocks too, which are the arguments Claude passed when it called the tool.

```json
{
  "context_management": {
    "edits": [
      {"type": "clear_tool_uses_20250919", "clear_tool_inputs": true}
    ]
  }
}
```

Whatever is cleared is removed outright, with no summary left behind. Claude Opus 5.6 and Claude Sonnet 5.6 receive no warning before tool results are cleared.